# Reading errors from Messages API requests that use async tools

A request to the Claude Messages API counts as using async tools when it has any one of three things: the wait tool, a running result, or a late result. A running result is a `tool_result` block that sets `status: "running"`. A late result is a `tool_result` that follows an earlier result of the same call. The wait tool is the tool whose name is always `wait`.

Validation failures for these requests generally arrive as a 400 `invalid_request_error`. The API returns the error before it calls Claude, so the problem lies in the request itself. Most messages open with the path of the block or field at fault:

```text
messages.2.content.0: a `tool_result` can set `status: "running"`, or follow an earlier result of the same call, only when the call's tool is a custom tool that the request defines.
```

The indexes in the path count from zero, so `messages.2.content.0` points to the first block of the third message. The rest of the message states a rule. Running results and late results are allowed only for calls to a custom tool that the request defines, and either one for any other tool gets this 400.

Two settings produce failures of a different shape:

* **Message threads.** A request that sends a tool result on a message thread can also get a 404 error, `thread_not_found`.
* **Batch processing.** Batches don't support async tools. A batched request that has the wait tool, or a `tool_result` block with a `status` field, ends with an `errored` result rather than a 400. That request has to be sent outside a batch.